**The four `session.status_*` events side by side**

The `session.status_*` family in Claude Managed Agents has four members:

- `session.status_running`: the agent is actively doing work.
- `session.status_idle`: the agent has stopped and is awaiting input.
- `session.status_rescheduled`: a retryable error occurred, and the session is (re)scheduling, ready to be picked up by the orchestration system.
- `session.status_terminated`: the session ended and is irreversibly unusable.

The last one is sent on completion as well as on error, so it does not prove that something failed.